**A `managed-settings.json` that permits claude.ai and Amazon Bedrock**

This Claude Code `managed-settings.json` combines login restrictions with a provider list (`allowedProviders` needs v2.1.285 or later):

```json
{
  "forceLoginMethod": "claudeai",
  "forceLoginOrgUUID": ["xxxxxxxx-xxxx-xxxx-xxxx-xxxxxxxxxxxx"],
  "allowedProviders": ["anthropic", "bedrock"]
}
```

The placeholder stands for your organization ID. Under this file, Claude Code starts normally for a developer signed in to your claude.ai organization and for one configured for Amazon Bedrock. Claude Code refuses at startup a session set up for any other provider. If a session that is already running switches to such a provider, its next request is refused.